"Accessing Claude with the API" is the starting point of the Claude Academy course "Building with the Claude API". This part of the course teaches the fundamentals of using the Claude API, and it names five topics: API authentication, basic requests, conversation management, system prompts and structured output generation. The course as a whole expects Python proficiency and access to an Anthropic API key.